**What goes in each item of the `plugins` list in a Claude Code marketplace?**

New to this. Do I have to fill in author, version and everything else for every plugin, or is less enough?

**Answer:** Only two keys are required for each object in the `plugins` array of `marketplace.json`: `name`, which identifies the plugin, and `source`, which tells Claude Code where to fetch it. `source` can be either a string or an object.

Beyond those, an entry accepts every field that a plugin's own manifest, `plugin.json`, accepts, apart from the directory listing fields. That includes `description`, `version`, `author`, `commands`, and `hooks`. If the plugin has no `plugin.json`, the entry serves as its manifest. If it has one, `plugin.json` is the manifest.